**Pre-launch checklist: cost controls for a Claude agent**

Work through these items before shipping an agent that relies on task budgets, the beta feature that gives Claude an advisory token allowance for a full agentic loop.

**1. Confirm the product supports it.** Task budgets belong to the Messages API, on supported models such as Claude Opus 5.6. Claude Code, Cowork and Claude Managed Agents do not have them. An agent built on Managed Agents caps its spend with session budgets, and the rest of this list does not apply to it.

**2. Collect a baseline with no budget.** Pick tasks that represent real traffic and run them with `task_budget` left out.

**3. Count both parts of each task's spend.** One part is `usage.output_tokens`, which covers text, thinking and tool calls, summed over every request in the loop. The other is the tokens in the tool results your client appends between requests. In Python, the bookkeeping after each response looks like this, where `tool_result_tokens` is a count your own code supplies:

```python
task_total += response.usage.output_tokens
task_total += tool_result_tokens
```

**4. Derive the starting value from the data.** Use the 99th percentile of the per-task totals. A round number picked by feel, or a fixed default reused everywhere, ignores how long your tasks actually run.

**5. Compare behavior and tune.** Rerun with the budget set, check what the model does differently, and raise or lower the value.

**6. Add the hard limit.** If cost or latency needs a firm cap, use both parameters. `task_budget` gives the model a target to pace against, and a reasonable `max_tokens` is the absolute ceiling that stops runaway generation on a request.